**Q: I heard Anthropic has a Managed Agents example where you hand over a CSV and get back a written report with charts. Did I hear right?**

You did. The data_analyst_agent cookbook for Claude Managed Agents takes a CSV as input and produces a narrative HTML report with charts, built using pandas and plotly. As the launch-your-agent skill's example bank (collected 2026-06-14) catalogues it, the cookbook demonstrates four primitives: environment `packages`, file mounting, streaming, and artifact retrieval. The bank recommends it as a reference for any "analyze my data and report" agent and places it among the applied cookbooks, the ones closest to a founder's real agent.